# How compaction works: a hand-built version in Python

Compaction is a way to keep a long-running Claude agent going when its conversation approaches the context window limit. The conversation is condensed into a summary, and the agent carries on from that summary. A minimal version needs three steps:

1. Render the conversation to a plain-text transcript.
2. Ask the model to summarize the transcript.
3. Replace the old messages with a fresh message list that contains only the summary.

The Claude Cookbook's sample function `demo_compact` (published March 20, 2026) does steps 2 and 3 in Python as shown here. `transcript` is the string from step 1, and `client` and `model` are arguments of the function.

```python
resp = client.messages.create(
    model=model,
    max_tokens=1024,
    messages=[
        {
            "role": "user",
            "content": (
                "Summarize the following agent transcript, preserving key "
                "decisions, facts learned, and open threads. Be concise.\n\n"
                f"<transcript>\n{transcript}\n</transcript>"
            ),
        }
    ],
)
summary = resp.content[0].text
return [{"role": "user", "content": f"[conversation summary]\n{summary}"}]
```

A single request produces the summary. The prompt names three things to preserve (key decisions, facts learned and open threads) and encloses the transcript in `<transcript>` tags. The returned history is one user message, headed by the label `[conversation summary]`.

Applied to a short synthetic conversation about model organisms for aging research, the function reduced the history from about 741 tokens to about 449, a 39% reduction. Compaction is lossy: a summary keeps decisions and major facts but may drop specific numbers or exact phrasing, and producing it costs inference. The sample is meant to make the mechanism concrete. The Claude API offers a tested native version, the `compact_20260112` context edit, used with the beta `compact-2026-01-12`.